# Questions and answers: Claude Code 2.1.281 across scripts, apps and the web

Version 2.1.281 of Claude Code came out on September 23, 2026. Several of its improvements touched ways of using Claude Code other than typing in an ordinary terminal session.

**Can agent definitions be kept in a file?**
Yes, when `-p` is used. The release let the `--agents` flag accept a path to a JSON file in that case, alongside the inline JSON that it already took:

```bash
claude -p --agents ./team-agents.json
```

**Does every agent passed to `--agents` need text in its `prompt`?**
No. An empty `prompt` became allowed in this version.

**Where was the faster resume easiest to notice?**
For very long sessions that had been compacted, the improvement showed most through the Agent SDK and Claude Desktop. A separate improvement shortened the resume time of long sessions that read many files, and their restored file cache matched the files as they were read.

**What did Claude Code on the web show when a cloud session couldn't open a file?**
It showed a file card, which the release improved to give one of two reasons: the file no longer exists, or the session's permission settings block reading it.

**Why do the Remote Control confirmation's options briefly not respond after switching back to the terminal?**
The pause is deliberate. The release made the options inactive again for a short time after the terminal window regains focus, which keeps a key pressed during the switch from answering the confirmation.